Lena's classifier keeps mixing up neighboring ticket types, and she has a few dozen tickets that colleagues already labeled by hand. The Claude Cookbook guide "Classification with Claude" puts such examples to work through retrieval-augmented generation (RAG), which means fetching relevant material and adding it to the prompt. The guide's classifier runs on Claude Haiku 5.5 in Python and introduces RAG to reduce confusion between similar categories.

The process has three steps. All 68 training tickets are converted into vector embeddings with VoyageAI's embedding model. When a new ticket arrives, a semantic search finds the 5 most similar training examples by cosine similarity. Those 5 examples are then included in the classification prompt sent to Claude to guide its choice. Lena can follow the same sequence with her own labeled tickets, using the `voyageai` package for the embeddings.